**"ngrok session expired" in Zoom Team Chat development**

"ngrok session expired" is an error covered by the Team Chat troubleshooting guide in the partner-built Zoom plugin for Claude, kept in the GitHub repository anthropics/knowledge-work-plugins. The guide traces it to free ngrok URLs, which expire after 2 hours. As a short-term fix, restart ngrok and update the Bot Endpoint URL, the Zoom Marketplace setting that has to match the ngrok URL for webhooks to arrive. As a long-term fix, move to a paid ngrok plan or deploy the app to production.